With a Claude API key stored in the `ANTHROPIC_API_KEY` environment variable, Ruby code doesn't need to pass the key explicitly. The Anthropic Ruby SDK looks at that variable by default when it builds a client. Writing `api_key: ENV["ANTHROPIC_API_KEY"]` gives the same result as omitting the argument from `Anthropic::Client.new`:

```ruby
anthropic = Anthropic::Client.new
```